**Q: I've worked on private equity deals where stock comp gets added back to EBITDA. Does datapack-builder follow that practice?**

It does. The datapack-builder skill, from the investment-banking plugin in Anthropic's financial-services repository, describes adding back stock-based compensation as the industry standard for private equity analysis and treats it as a non-cash operating expense. Two conditions come with that guidance. The treatment has to be consistent across all periods in the data pack, and a note should be added if the amount is unusually high or includes one-time grants.